**`safeguards_storage` and a workspace's EFS status**

`inference_data_privacy.safeguards_storage` takes a Claude workspace off Enterprise Frontier Safeguards (EFS, beta) when an Admin API request gives it type `internal`. The switch isn't immediate. After it has taken effect, the workspace's new Sealed Safety Data is sent to Anthropic-managed storage in place of the customer-owned Amazon S3 bucket. One exception applies: this redirect to Anthropic-managed storage doesn't happen if the workspace returns to Legacy Zero Data Retention (ZDR).